An accounting firm whose clients take payments through Square has to get that point-of-sale activity into each client's ledger. For clients on QuickBooks Online or Xero, this booking can be done from Claude, with every client's Square activity going into that client's own books. Managing a client's Square invoices and subscriptions is covered as well. The Claude marketplace plugin that provides both functions is NumbersGame MCP Square, which its listing also calls Numbers Game – Square.